The Zoom plugin for Claude, on its UI Toolkit troubleshooting page, gives four pieces of advice for a Zoom Video SDK UI Toolkit session that doesn't join. The JWT (JSON Web Token) should be generated server-side. Its TTL, or time to live, should be kept short. The developer should check for clock skew. Finally, the app should log the join errors that the toolkit callbacks surface.